Sofia maintains a library-catalog integration, a Model Context Protocol (MCP) server that librarians use through Claude Desktop on Windows. She has two complaints on her desk: searches sometimes fail in the app with no explanation, and connecting feels slow. She has Chrome DevTools open inside Claude Desktop, having created `developer_settings.json` with `allowDevTools` set to true and pressed `Ctrl+Alt+I` (on macOS it would be `Command-Option-I`), but she is unsure which tab answers which complaint.

Two panels do the work. The Console panel is the one for inspecting client-side errors, meaning errors on Claude Desktop's side, so the unexplained failures send her there. The Network panel is for inspecting message payloads and connection timing. It serves the slowness complaint through its timing information, and it also lets her examine message contents when a search looks wrong.